**Who says yes when a command reads outside the project?**

Marcus administers Windows laptops, where Claude Code doesn't sandbox shell commands. He wants a person to decide whenever a command in a Claude Desktop Code session is flagged for reading outside the project, but some developers report never being asked.

Under `blockReadsOutsideWorkingDirectories` without a running sandbox, a command needs approval if Claude Code recognizes it as reading outside the working directories (the session's folder plus allowed roots) or can't analyze its command line. Claude Code normally asks the user first, even in bypass permissions mode.

There is one exception. In Auto mode with the Claude API as provider, in Claude Desktop 19.39161.0 or later, the safety classifier can approve the command without asking, and it can do so in **Plan** mode too. Marcus turns off Auto mode so that Claude Code asks the user.